**Q: The raw frames from the Zoom Windows Meeting SDK are RGB, so I sized my buffer at three bytes per pixel. Why does the picture look corrupted?**

The frames are not RGB. According to the Zoom plugin's troubleshooting guide, they arrive in YUV420 (I420) format, which stores the image as three planes named Y, U and V. The buffer size is `width * height * 1.5` bytes, not `width * height * 3`. The Y plane takes `width * height` bytes, and the U and V planes each take `(width/2) * (height/2)` bytes. If the video still looks corrupted, or the frame size or color is wrong, the guide's checklist has one more item: make sure that rotation is handled correctly for 0°, 90°, 180° and 270°.